**Q: I attach receipts right inside my accounting software. Will the month-end-prep skill count those?**

It will. In Step 5, the receipts check, the month-end-prep skill from Anthropic's Small Business plugin tells Claude to look in the ledger first, because an attachment on a transaction counts as a receipt on file. The field that shows an attachment differs by ledger:

- QuickBooks uses `AttachmentCount`.
- Xero uses `has_attachments`, which is returned only with `include_line_items=true`.
- Zoho Books uses `has_attachment`, on invoices and expenses.

The Xero and Zoho Books names differ by one letter: Xero's field is plural and Zoho Books' is singular. A Xero request made without `include_line_items=true` does not return the field.